Two engineers at a university IT department have been asked to list every place their systems use encryption. There are hundreds of repositories and configuration files, and they expect any spreadsheet they build by hand to be stale within a semester.

According to Anthropic Cybersecurity Lead Michael Moore, AI agents can do much of this searching. His article "Seven security projects for defenders to start now" (December 18, 2026) describes a cryptographic inventory, a record of where an organization uses cryptography, as the starting point for a post-quantum cryptography migration. Moore says agents can help build it by scanning code and configurations for three things: cryptographic libraries, algorithms, and certificates. He adds that agents can keep the inventory current as systems change, which speaks to the engineers' worry about a list that falls out of date.